**My new agent only needs to read a help page. How do I avoid handing it the whole toolset?**

Flip the default. On the agent toolset in Claude Managed Agents (beta), set `default_config.enabled` to `false`, so tools start off, and then enable only the ones the job calls for. For an agent that just reads your help center, that could be `web_fetch` alone.

Anthropic recommends this pattern as the way to give an agent the smallest tool set. Watch the spelling in your SDK: Java and PHP write the setting as `defaultConfig.enabled`, and C# and Go write it as `DefaultConfig.Enabled`.